**Q: Our client relationships all live in Salesforce. If we connect it to Claude, my understanding is that the access rules we've already set up still apply. Correct?**

A: That matches what Salesforce says. In its statement on Anthropic's Claude for Financial Advisors page, Salesforce says that connecting Salesforce to Claude "lets the relationships firms have built on our platform travel with the advisor, within the permissions and controls they already have in place." Salesforce's premise is that advisors do their best work with the full picture of a client in front of them, and it says that it and Anthropic are giving firms more ways to put trusted client data to work.